A designer opens Claude Code Desktop on her company Mac to preview an animation on a simulated iPhone. There is no device to tap, only the sentence "The simulator isn't available while the full VM sandbox is required." Claude can't drive the simulator for her either.

That message appears when the organization has set the `requireCoworkFullVmSandbox` policy key. The key disables two things together: the iOS Simulator pane, which is the public beta view on macOS that streams a simulator beside the conversation, and Claude's simulator tools. Both stay disabled until an administrator removes the key, so the designer's next step is a request to her administrator that names `requireCoworkFullVmSandbox`. This differs from the `disableMobileSimulatorTools` managed setting, which blocks only Claude's tools and leaves the pane working for a person's own taps.